`X-Forwarded-*` headers sent by a load balancer or Ingress have no influence on the `redirect_uri` that Claude apps gateway uses with the identity provider, nor on the gateway's discovery document. Both come from a single configured value, the external `https://` origin, for example `https://claude-gateway.internal.example.com`. Whenever the gateway binds to something other than a loopback address, that value must be set. It lives in `gateway.yaml` as the `public_url` field of the `listen` block.